**Decision guide: Claude Console or Admin API for EFS customer-owned storage on Amazon S3?**

Customer-owned storage, part of the Enterprise Frontier Safeguards (EFS) beta, can be set up for an Amazon S3 bucket by hand in the Claude Console or largely by script through the Admin API.

*The Console route* follows a fixed sequence. You update your cloud organization's policies to admit select external accounts, create the bucket with its encryption key, create the roles that let Anthropic reach the bucket, and finally connect and test the bucket in the Console. A passing test clears the bucket for use in a workspace.

*The Admin API route* suits two cases: you want the setup scripted, or you manage many workspaces. Its requests register, check, and attach the bucket. Each one needs an access token with the `org:admin` scope, issued to an account that has the admin role. A script has to allow for the token being short-lived, and a 401 error is the signal to get another.

*Can a script avoid the Console entirely?* It cannot. The setup file is obtained in the Console, where the **Connect storage** dialog provides it, and an Organization Admin is the person who gets it. Include that manual step in the plan for any automated rollout.

*Does the route change the commitment?* Both end in the same tie. In the Console, first use is selecting the bucket for a workspace and saving, or creating a workspace with it. In the API, it is the first attach request that succeeds. From then on the bucket, its name, its key, and its roles are tied to that Anthropic organization, and you should regard this as permanent.